**Fast mode after a move from Claude Opus 5**

Fast mode is requested with this setting:

```text
speed: "fast"
```

What happens to it in a migration from Claude Opus 5 depends on where it appears. In Claude Managed Agents, remove it. In Messages API requests on the Claude API, keep it only if fast mode is available for the target model, and re-baseline cost against fast mode prices if it stays. Claude Fable 5.2 doesn't need the `fast-mode-2026-02-01` beta header, though requests that still send it keep working.